**Q: Removing unreachable code during a port: allowed or not, per the toml diff report?**

It depended on the code, and the ruling was split. The run1-toml difference report in Anthropic's code-migration-kit-with-claude-code looked at two pieces of toml 0.10.2's encoder that Translation B (scratch baseline) removed and Translation A (rulebook) ported 1:1.

The `u`-prefix strip was genuinely dead and its removal harmless. That row was ruled "both defensible", and the report considered rulebook rule S0, which forbids deletion, too blunt for this case.

The flatten loop in `TomlArraySeparatorEncoder` was different. It was a live subclass extension point, and removing it forecloses behavior that Python permits, so that row was ruled "rulebook right".